Marta is reviewing a contractor's grocery-ordering agent before launch. She has to confirm that the cache marks sit in sensible places and needs a known-good arrangement to compare against.

The reference agents in Anthropic's commerce-agents repository place three cache breakpoints, each ending a span that the next call reads back. All three come from `commerce_common/prompt_assembly.py`:

1. `with_tool_cache_control(tools)` marks the last tool.
2. `build_system_blocks(static)` marks the static system text. Nothing per request goes in `system`; on a model before 5.5, the per-request context instead sits in a second system block behind this mark.
3. `build_request_messages(messages, rolling_breakpoint=...)` marks the newest persisted message.

These match the order of the cacheable prefix, which runs `tools`, then `system`, then the messages. Marta can check the contractor's requests for one mark at the end of each of those three parts.